# Self-test: MCP tunnel CA replacement on Kubernetes

Each item concerns the certificate authority (CA) of a Claude Enterprise MCP tunnel installed as `mcp-tunnel`.

**1. You supplied only a server certificate. Does "replace your own CA" apply?**
No. It is reserved for installs where you provided both a CA and its key, as it puts that key in the deployment.

**2. A CA you supply expires in 60 days. Will setup accept it?**
It won't. Server certificates from the setup component last 90 days, and a CA that expires sooner is refused.

**3. Setup created your CA and you just replaced it on Helm. Where does the `ca.crt` for verification come from?**
From the install's own Secret. This line overwrites a local `ca.crt`:

```bash
kubectl -n mcp-tunnel get secret mcp-tunnel -o jsonpath='{.data.ca\.crt}' | base64 -d > ca.crt
```

The decoded `tls.crt` from the same Secret goes into `openssl verify -no-CApath -no-CAstore -CAfile ca.crt`. `OK` permits `kubectl -n mcp-tunnel rollout restart deployment/mcp-tunnel` followed by `rollout status`. Without it, nothing gets revoked.

**4. And when you supplied the CA?**
Run the same `openssl verify` from the directory holding your new `ca.crt`. On failure, revoke nothing, resolve any setup error and redo the issuing step, preserving the old Secret name you recorded. On success, restart the deployment and wait until `kubectl -n mcp-tunnel get pods -l app.kubernetes.io/component=gateway` has no old pod.

**5. Your self-supplied CA install is managed by Argo CD. What replaces `helm upgrade --set setup.force=true`?**
One full sync while `setup.skip` is `false`, after which you set `setup.skip` to `true` again.